**What a Bedrock session list says about each session**

Listing Managed Agents sessions on Amazon Bedrock with the beta endpoint `GET /anthropic/v1/sessions` yields a summary per session. Identity comes from `type: "session"`, an `id` of up to 64 characters prefixed `sesn_`, `resource_arn`, and a `title` that is null until someone sets it. Timing is covered by `created_at`, `updated_at` and `archived_at`. The originating agent is in `agent`, the creator flag in `created_by_me`, attached memory stores in `resources`, the current state in `status` and token counts in `usage`. This item type is called `BetaManagedAgentsBedrockSessionListItem`.